**Labels after `Enterprise managed settings` in `/status`**

`Enterprise managed settings` appears on the `Setting sources` line of Claude Code's `/status` when a managed source is in effect. The label in parentheses identifies the selected source:

| Label | Source |
| :- | :- |
| `(remote)` | Server-managed settings from claude.ai or a gateway |
| `(plist)`, `(HKLM)` | An MDM or OS policy |
| `(file)` | `managed-settings.json` |
| `(drop-ins)` | The drop-in directory |
| `(file + drop-ins)` | Both of those |
| `(HKCU)` | The user-writable registry fallback |
| `(parent process)` | An embedding host |
| `(helper)` | A `policyHelper` configured by the selected MDM or file source |